The aia-generation skill in the ai-governance-legal plugin of Anthropic's claude-for-legal repository includes a privacy handoff. When the assessed AI system involves personal data, Claude flags running this command in parallel, if the privacy plugin is installed:

```
/privacy-legal:pia-generation [system name]
```

The skill states that an AI impact assessment (AIA) does not substitute for a PIA, the review that asks whether personal data is handled lawfully, and that both should be run.